**Record, events, and sandbox: gone together**

Three things disappear at once, with no way back, when a Claude Managed Agents (beta) session is deleted: the record, the events, and the sandbox. That suits a session whose history nobody needs anymore. If a teammate may still want to read through what happened, the goal is different, namely to prevent new events while the history stays available. Archiving the session does that. Wait for the session to be `idle` before either action.